`ResultError` is the exception that the Claude Agent SDK for Python raises when a run ends with a terminal error result, for example after exceeding `max_turns` or `max_budget_usd`. The Claude Cookbook's scheduled repository reviewer catches it around each review run, prints one `REVIEW-CYCLE-INCOMPLETE` line with the stage, `exc.subtype`, `exc.terminal_reason` and the cost from `exc.data`, and re-raises. The run therefore stops at the failure and never reaches a success line.

```python
except ResultError as exc:
    cost = (exc.data or {}).get("total_cost_usd")
    cost_str = f"{cost:.4f}" if isinstance(cost, (int, float)) else "n/a"
    print(
        f"REVIEW-CYCLE-INCOMPLETE stage=run-1 subtype={exc.subtype} "
        f"reason={exc.terminal_reason} cost_usd={cost_str}"
    )
    raise
```